Flags accepted by `ant apply`, the Anthropic CLI command that manages Claude Platform resources as version-controlled files, include these six:

- `--dry-run`
- `--yes`
- `--force`
- `--prune`
- `--upgrade`
- `--lock-file`

A flag is written after the command name, with two leading hyphens, as in this invocation:

```bash
ant apply --dry-run
```